No eligibility check and no eligibility mark are needed from the platform when Anthropic has said that its customers apply directly for Enterprise Frontier Safeguards (EFS). The usual approval wait is replaced too. The customer is treated as one without EFS while the platform makes any missing user profile, passes along the application instructions, polls feature statuses and sets up the customer's bucket and key. That treatment ends at the final step, attaching the user profile ID to each Claude API request, which completes onboarding for a customer who applies to Anthropic.